**Is it one program per tool call, or can a single call do several steps?**

One call to the Claude bash tool can chain steps with `&&` or a pipe, and common patterns do exactly that:

```bash
pytest && coverage report                      # run tests
npm install && npm run build                   # build a project
find . -name "*.py" | xargs grep "pattern"     # search code
ps aux | grep python                           # inspect processes
```

Each line arrives as the command in one `tool_use` block. Your application runs it in the bash session it owns and returns the output in a `tool_result` block. Treat every command as untrusted input: validate it with an allowlist rather than a blocklist, and run the session in an isolated environment such as a container or virtual machine.